A chatbot request to Claude may have to carry four things: a role, an end user's question, behavioral rules, and guidance for specific situations. One arrangement gives the role to the system prompt and puts the other three in the user turn. The question comes first, enclosed in XML tags:

```text
<user_query>
{{USER_QUERY}}
</user_query>
```

The rules for interaction follow it, and the scenario guidelines close the turn. This ordering is the one used in the AcmeBot enterprise chatbot example of role prompting.